PHP 8 property types such as `string` and `bool` are what the Claude PHP SDK reads to build a JSON schema for structured outputs, the feature that shapes Claude's answer as schema-following JSON. The derived schema is then transformed by the SDK.

```php
class ContactInfo implements StructuredOutputModel
{
    use StructuredOutputModelTrait;

    public string $name;
    public bool $demo_requested;
}
```

After sending a request with `outputConfig: ['format' => ContactInfo::class]`, the answer is available as a typed `ContactInfo` object, obtained by calling `$message->parsedOutput()`.